Depending on what format a surveyor uploads, a land-parcel agent decides on the spot which parsing library to fetch. Those mid-task downloads fail in its restricted sandbox, and the developer is tempted by the single switch that permits all library sources.

Claude Managed Agents (beta) has a narrower fix for a cloud environment with `limited` networking. When the agent installs packages while it runs, list only the registry hosts it needs in `allowed_hosts` and keep `allow_package_managers` at `false`. The broad switch would also open every repository and path on `github.com`, `gitlab.com` and `bitbucket.org`, where anyone can publish and sandbox code can upload. In Python, with a placeholder registry host:

```python
"networking": {
    "type": "limited",
    "allowed_hosts": ["registry.example.com"],
    "allow_package_managers": False,
},
```

The case differs when the environment's `packages` setting lists packages; that requires `allow_package_managers` to be `true`.